**Why the final change list can differ from the one first chosen**

The set of changes that a Claude API workload ends up with may be shorter or longer than the set picked earlier on the eval. Shorter, when a change was switched off and the thing it targets showed no measurable difference, since a smaller set is preferred. Longer, when a previously excluded change was tried and helped, in which case the updated result goes through the check one more time. These edits come from the removal and addition check of a measured latency search.